**Q: I have an afternoon to improve how `claude-sonnet-5-5` uses my tools through the Claude API. Where does the time pay off most?**

Spend it on the `description` fields. An extremely detailed description is by far the most important factor in tool performance, and that guidance covers `claude-sonnet-5-5` along with the other models that support tool definitions. For each tool, write out:

- what it does
- when it should be used, and when it shouldn't
- what every parameter means and how it changes the tool's behavior
- caveats and limitations, such as information the tool doesn't return when its name leaves that unclear

Aim for at least 3–4 sentences per tool, and go longer for complex ones. More context makes it easier for Claude to determine when and how to call each tool.